An equity research associate finds a rumored trial result with no reference behind it, and separately wants a guess at when a rival drug might launch. She asks how a careful report should treat each.

The asset-comps workflow in the anthropics/life-sciences GitHub repository answers both in its synthesis phase. A finding that lacks a source is either left out or stated as unverified in Gaps, the map's section for what couldn't be found, verified or searched. Claude is told not to present it as fact.

Launch timing and other projections are allowed, but they must be labelled as estimates, and the map must say what they rest on. The rule is short: "Only stated dates are facts". The associate's rumored result would therefore appear, if at all, only as unverified in Gaps, and the launch guess would be marked as an estimate along with its basis.